**I'm porting a `computer_20251124` agent from the Claude API to Amazon Bedrock's `bedrock-runtime`. Can I keep sending my `anthropic-beta` header as is?**

No. With Amazon Bedrock's InvokeModel API, the beta value moves out of the headers and into the JSON request body, as an item in the `anthropic_beta` array. The relevant part of the body looks like this:

```json
{
  "anthropic_beta": ["computer-use-2025-11-24"]
}
```

Mind the spelling: the body field has an underscore, whereas the HTTP header `anthropic-beta` has a hyphen. The value stays `computer-use-2025-11-24`. Since `computer_20251124` is a beta version of Claude's computer use tool, every request that uses it needs this value.